Existing entries survive an addition to a Claude Tag Bundle's list only if they travel in the same request. To keep `acme-labs/*` and `acme/api` writable while granting `acme/web`, name all three. The same rule has a timing risk: if a person added a repository in claude.ai after your read and your list lacks it, it's removed. In the Python SDK, the full list goes to `repositories.update` (Claude Tag API, beta, Claude Enterprise organizations only):

```python
client = anthropic.Anthropic()

client.beta.organization.claude_tag.bundles.repositories.update(
    "capp_011CZkZjLP1cWxj5EtMmdgbq",
    repositories=["acme-labs/*", "acme/api", "acme/web"],
)
```